**Side by side: three slices that all scored zero**

A travel-planning assistant on Claude Fable 5.1 was tested against the Claude API's preserved-thinking check, which in `drop_block` mode discards replayed thinking blocks whose earlier conversation was edited. Three test slices went through `drop_block_probe.py`, the replay script, and none lost a block. The zeros mean different things.

| Slice | Thinking replayed | Reading |
|---|---|---|
| A: itinerary planning | On most turns | The wanted result |
| B: harness strips thinking before sending | None | Broken measurement |
| C: production greetings and one-line lookups | Almost none | A finding about exposure, not a pass |

Slice B triggered the script's warning for conversations whose maximum replayed-thinking count is zero. With no thinking block going back to the API, failure was impossible, which is why that count comes first on each run.

Slice C was thin for other reasons. Many of its requests opened a conversation and so had nothing to replay. The rest were short turns, which Claude Fable 5.1, an adaptive-thinking model, often answers with no thinking block at its default effort. If production really looks like this, the report should say that the traffic has little exposure to the check.

To test the harness itself, record a purpose-made capture. Either give the assistant tasks that need reasoning, or raise `output_config.effort` (`"max"` on Claude Fable 5.2) so that assistant turns contain thinking. Leave every other part of the request as production sends it.